A nonprofit director has a year of survey findings and wants Claude to turn them into slides for her board. Her draft crams three conclusions onto one slide and saves the main point for the end.

The pptx skill in Anthropic's anthropics/skills GitHub repository, a folder of instructions that Claude loads for PowerPoint work, addresses both habits. It tells Claude to put one message on each slide, so the deck moves theme by theme, message by message. The three conclusions would therefore become three slides.

For ordering, the skill names the pyramid as a common structure. The main message comes first, followed by an executive summary that previews the sections, then the sections themselves, then a conclusion. That conclusion usually carries next steps that act on the findings.